BlackLine claims in its Claude Marketplace listing to optimize invoice-to-cash operations. Four areas fall under that term in the listing, and the platform is said to streamline each: collections, cash application, credit and risk management, and dispute resolution. BlackLine names its goals for this work as improving working capital, accelerating cash flow and reducing days sales outstanding.